Six settings levels can be reported as the origin of the value that says whether Claude is on in a Claude Tag Slack channel. The Anthropic Terraform provider names them `default`, `slack_channel`, `slack_default`, `slack_grid_channel`, `slack_parent_channel` and `slack_workspace`. Each is a read-only nested attribute of `sources.enabled` on the `anthropic_beta_claude_tag_slack_channel` resource, the attribute that tells where the channel's `enabled` value comes from.